An Activity Feed record in the Claude Compliance API can name a specific user even though that user did nothing, because work Anthropic performs on someone's behalf may be attributed to them rather than to `system_actor`. The same attribution is used when a person signed in to claude.ai or the Claude Console really did take the action. Both cases show `actor.type` set to `user_actor`, with the fields `user_id`, `email_address`, `user_agent` and `ip_address`.